Claude Opus 5.6 and Claude Sonnet 5.6 come with two behavior changes on the Claude Platform, as stated in Anthropic's changelog. First, structured outputs, meaning responses shaped to a schema, no longer guarantee a schema match. Second, thinking summaries no longer stream. Both changes apply to both models, `claude-opus-5-6` and `claude-sonnet-5-6`.